**Pointing Claude at the files it needs**

Before Claude can draft contracts or update a spreadsheet on your computer, it needs to know where those files are. For a vendor onboarding job, pick out the folder holding the vendor tracker, contract templates and vendor details. Then, with Claude Desktop downloaded and a Cowork session started, go to the chat bar and choose that folder through the option labeled "Work in a folder."